When a Claude response from the computer use toolset `computer_toolset_20260801` contains three `tool_use` blocks, the reply needs three answers. They travel together in a single message, the next one with the `user` role. Every answer is a `tool_result` block, and the field that pairs it with its originating call is `tool_use_id`, which repeats that call's `id`.